**Which identifier should my logs keep for failed Claude API calls?**

*We're designing log fields for a Go service built on the Anthropic Go SDK. If something breaks next month and we ask Anthropic support for help, what do we want to have recorded?*

Record the request ID. The SDK reads it from the response headers and places it in the `RequestID` field of `*anthropic.Error`, the error type returned when the API responds with a non-success status code.

```go
var apierr *anthropic.Error
if errors.As(err, &apierr) {
	println("Request ID:", apierr.RequestID)
}
```

If your service already logs `err.Error()`, check those lines too: for an error status, that text contains the status code and any request ID. A dedicated log field filled from `apierr.RequestID` saves you from digging it out of the message.